Mateo is changing the search ranking code in a repository with opinionated reviewers. He wants Claude's review from `/ship`, the Claude Code command that opens a pull request, reviews it, and works on feedback. He would also like to read the findings and word any replies himself before anything is pushed.

He can ask for that in plain language. While the review is running, he sends Claude a message like this one:

```text
From now on, don't push code changes or reply to reviewers without asking me first. Show me the review findings and wait.
```

The aim is to see `/ship`'s review findings, or a reviewer's comment, before Claude acts on them. Timing matters, since the watch, Claude's ongoing work on the pull request, starts after the review. Mateo should treat the message as a request to Claude only, because Claude Code doesn't enforce it.